**Skill-creator, gathering requirements: better to hold some questions back than send them all at once, right? And when do I stop?**

Yes. In Step 1, where concrete usage examples are collected, the skill-creator guide from the plugin-dev plugin (anthropics/claude-plugins-official) tells Claude to avoid asking too many questions in a single message, because that can overwhelm users. The advice is to start with the most important questions and follow up as needed for better effectiveness.

The stopping point is defined by understanding. Step 1 concludes when there is a clear sense of the functionality the skill should support. After that, the process moves to Step 2, planning the skill's reusable contents.